# Why the infringement-triage skill never reaches a conclusion

The ip-legal plugin (IP Counsel Plugin) in Anthropic's claude-for-legal GitHub repository includes a skill called infringement-triage. It covers trademark, copyright, patent and trade secret, and it produces a list of flagged factors cutting each way. It does not produce a finding. The skill is for assessing whether someone is infringing your intellectual property or you might be infringing theirs, for the moment a knockoff or copycat surfaces, and for deciding whether a matter is worth pursuing and how.

One sentence governs every run: "This is a triage, not a finding of infringement or non-infringement." The skill calls this the loudest guardrail in the plugin and instructs Claude to place it at the top of every output without dropping or softening it. The skill's reasoning is that saying something does or does not infringe is a legal opinion. That opinion requires an attorney's judgment on the facts, the scope of the claim or right, the relevant jurisdiction's law and the likely defenses.

The skill also names the cost of skipping attorney review. Sending a cease-and-desist, refusing to stop, filing suit or deciding not to, on the strength of a triage alone, is how companies end up on the wrong side of fee awards, Rule 11 sanctions, declaratory-judgment actions and, for patents, treble damages.

On the direction of error, the skill takes a side. It describes under-calling a conflict as a one-way door: a cease-and-desist goes unsent and a mark goes generic in the market, a claim goes unchased and the statute of limitations runs, or a copied copyrighted work stays on the site. Over-calling is a two-way door because the attorney narrows it. Claude is told to stay on the two-way door side.